The egress gateway in self-hosted Claude Managed Agents is an optional proxy that sits between your sandboxes and the internet. The server listens for the gateway on a port separate from the one for API requests. That listener is off by default. When turned on, its default address is port 8410 on every interface, and it asks for the gateway's key.